**Anatomy of a plugin eval in Claude Code**

A Claude Code plugin can be tested with the shell command `claude plugin eval`, available in Claude Code v2.1.269 and later. The command runs the plugin against a suite of test cases and scores what comes back.

The suite is stored inside the plugin, in a directory named `evals/`. Every case has a subdirectory of its own that holds two kinds of material. The first is a prompt: a realistic message that someone using the plugin might type, for instance a request that one of the plugin's skills ought to handle. The second is one or more graders. A grader is a pass/fail check on what Claude produced. It might match a regex against the reply, confirm that a particular tool was called, or hand the reply to a second model that judges it against a rubric.

To run a case, Claude Code opens a fresh, isolated, non-interactive session with the plugin loaded and sends the prompt. Claude works until it finishes or until it reaches the case's turn limit or time limit. The graders then inspect the final reply, the transcript or a file that Claude created, and each one passes or fails.

A single run of a non-deterministic agent reveals little, so the default is three runs per case. Scoring has three levels:

1. A run scores the fraction of its graders that passed, with weights applied if the author set any.
2. A case scores the mean of its runs.
3. A case passes when its score meets `--threshold`, whose default is `1.0`.